Scaling was the theme shared by the titles of two customer talks given in London on 19 May 2026. Base44 presented "From one person to 80: Scaling a hypergrowth engineering org with Claude Code," and Spotify presented "Coding is no longer the constraint: Scaling devex to teams and agents at Spotify." Both companies gave these talks at Anthropic's Code with Claude London.